**The `PreToolUse:<tool> hook failed` notice in Claude Code**

`PreToolUse:<tool> hook failed` is a notice Claude Code shows for a hook that runs before a tool call. When your hook's stderr appears under it, the hook did not stop the call. For instance, a hook on the Bash tool that writes `something broke` to stderr and exits with code 1 produces that line under `PreToolUse:Bash hook failed`:

```text
something broke
```

If the stderr message is cut off, turn on debug logging and rerun the hook to read the remainder.